**`UserProfiles.New`, `Get` and `Update` (Anthropic Go SDK, beta)**

`New`, `Get` and `Update` on `client.Beta.UserProfiles` each return `*anthropic.BetaUserProfile` in the Anthropic Go SDK. `New` creates a user profile with POST /v1/user_profiles. `Get` retrieves one with GET /v1/user_profiles/{user_profile_id}. `Update` targets that same per-profile path, and its HTTP method is POST. All three are beta.

```go
client.Beta.UserProfiles.New(ctx context.Context, params anthropic.BetaUserProfileNewParams) (*anthropic.BetaUserProfile, error)
client.Beta.UserProfiles.Get(ctx context.Context, userProfileID string, query anthropic.BetaUserProfileGetParams) (*anthropic.BetaUserProfile, error)
client.Beta.UserProfiles.Update(ctx context.Context, userProfileID string, params anthropic.BetaUserProfileUpdateParams) (*anthropic.BetaUserProfile, error)
```